Claude Fable 5.1's autonomy block is system prompt text that opens by telling the model the user isn't watching and then has it proceed without asking permission for requested work. It can be adapted for products that need specific confirmations: the developer writes a sentence listing them and places it after the opening sentence, which stays as written. The block has a possible side effect, too. It can make the model less likely to ask about ambiguous requests, a trade-off worth checking on the developer's own tasks.